At a furniture manufacturer, the service hosting the company's encryption keys goes down at noon. The parts-lookup tool built on Claude Platform keeps working for a while, then starts failing shortly before 1 p.m., and the developer suspects an unrelated bug.

The delay matches how customer-managed encryption keys (CMEK) behave. The key lives in your key management service (KMS), and a KMS outage can stop Anthropic from reaching it. Requests that store data under the key might still succeed for up to 1 hour. After that, they fail until Anthropic can reach the key again. On Claude Enterprise, the affected requests include messages in chat and in voice mode.

The developer's effort belongs on getting the KMS reachable again. Successes early in an outage don't show that Anthropic can reach the key.